**Can the servers stay up during an upgrade?**

Upgrading self-hosted Claude Managed Agents normally takes the server offline, but there is a case where Kubernetes operators can leave their servers running. Compare the old and new version numbers. If the first two numbers match and only the third has changed, no database migration is involved. On either Kubernetes or Docker Compose, you may then omit the backup and the per-release "From" changes. An upgrade of this kind is the installation of a patch release.